**Graceful degradation in MCP extensions**

Graceful degradation is the Model Context Protocol (MCP) rule for the case where one side supports an extension and the other side does not. The responsibility falls on the supporting side, whether that is the client or the server. It needs to take one of two paths: fall back to core protocol behavior, or reject the request with an appropriate error if the extension is mandatory.